A preliminary trial balance and income statement appear midway through the five-day close laid out in Anthropic's finance plugin, along with a first flux (variance) analysis of that income statement and the work of investigating and resolving material variances. The same day finishes every balance sheet reconciliation, posts the adjusting entries those reconciliations turned up, and wraps up intercompany reconciliation and elimination entries. The `close-management` skill in the knowledge-work-plugins repository assigns this set of tasks to Close Day 3, or T+3.